A developer at an outdoor gear shop has deployed a shopping agent that Anthropic hosts, and she wants to know which piece of code answers when the agent looks up a tent or checks a cart.

In the anthropics/commerce-agents repository, that piece is storefront-mcp-server, found at `shopping-agent/managed-agents/storefront-mcp-server/`. It is the MCP server that a hosted shopping agent on the Managed Agents API (beta) calls. The platform runs the agent's loop and holds the session, while commerce data stays behind an MCP server that the retailer hosts.

The server exposes the storefront tools over a `StorefrontBackend`, the layer that connects to the retailer's systems. By default it serves the retail example's mock storefront, so what she sees on a first run is the example's data, not her shop's. It is a reference server and the part she is expected to replace.